`has no effect in this session` and `has no effect on dangerous rm commands in this session` are Claude Code startup notices about `CLAUDE_CODE_EVEN_MORE_DANGEROUSLY_SKIP_PERMISSIONS`. That variable (v2.1.311 or later) is meant to let `rm` and `rmdir` on critical paths run unprompted in `bypassPermissions` mode. Either notice tells you it isn't doing so: removals keep their usual prompt or denial for the whole session. Possible causes include a `PermissionRequest` hook or a `claude` started inside another session. Use the variable only in an isolated environment whose contents you can afford to lose.